# Choosing how to extend Claude Code

Claude Code has five extension mechanisms: skills, hooks, MCP, subagents, and plugins. A plain first prompt in a fresh session usually works without any setup, so extensions matter most when a project has knowledge, rules, or constraints that Claude can't see in the code. This guide covers three of the five.

**Must the instruction hold every time?** Claude Code instructions come in two kinds. A non-deterministic instruction is text that Claude, the model, reads and decides how to act on, with no guarantee that it will be followed. A deterministic instruction is configuration that Claude Code, the harness around the model, applies itself.

| Need | Choice | Reason |
| :- | :- | :- |
| Guidance Claude may weigh | Skill | It is non-deterministic, like a prompt or `CLAUDE.md`. |
| A rule with no exceptions | Hook | It is deterministic, like a deny rule or a managed setting. |
| Separate work alongside the conversation | Subagent | Claude delegates the task and the main conversation stays focused. |

**Is the work independent, noisy, or in need of a fresh reviewer?** Subagents suit parallel work, keeping noisy output out of your way, and independent review. Each of those uses costs extra tokens. Passing the same task to a subagent doesn't improve the answer. A fresh reviewer is a different case, and it helps because it hasn't seen the reasoning behind the work.

**Does an unattended run need to keep going?** A `Stop` hook can send Claude back to work when nobody is watching, and so can the `/goal` command.

MCP and plugins are the other two options to consider next to skills, hooks, and subagents when the defaults aren't enough.